Cancelling worked in every test of a car-auction site's market-report agent except one. Normally a closing event came back, even when the cancel landed before any review began. In the odd case, the session had already paused at its spending cap, and no such event arrived.

Both behaviors are expected in Claude Managed Agents (beta). An outcome is a task that a grader scores against a rubric. A `user.interrupt` arriving while an outcome is active yields `span.outcome_evaluation_end` with `result: "interrupted"`, whether or not the grader had started evaluating. If it hadn't, `outcome_evaluation_start_id` on that event is an empty string.

The exception is a session paused at its session budget (`budget_reached`). An interrupt sent then is accepted and ignored, and the outcome stays active, so the cancel handler shouldn't wait for an `interrupted` result there.